The JFrog plugin for Claude Code integrates two kinds of component, JFrog Platform Skills and MCP tools, and pairs them with simple authentication. Its listing in the Claude plugin marketplace says the plugin provides "reliable, native access to the entire JFrog Platform." JFrog is the maker of this official plugin, which connects Claude Code to the platform.